Teams running Claude through Microsoft Foundry, Claude Models on Google Cloud (Google managed or Anthropic managed), Claude Platform on AWS, Amazon Bedrock including bedrock-runtime, or the Claude API can all give Claude file-based memory that persists between conversations. The model has to be Claude 4 or later. On every one of these platforms, the feature that does this, the memory tool, carries stable status.